Runtime join errors can occur in the full-page Client View of the Zoom Meeting SDK for Web when some optional fields are passed as undefined, the Zoom plugin's skill warns. Its example avoids this by starting from `signature`, `meetingNumber`, `userName`, `passWord` and the `success` and `error` callbacks, then adding `userEmail`, `tk` or `zak` only if a real value exists:

```javascript
if (zak) joinPayload.zak = zak;
```

The finished `joinPayload` object is then handed to `ZoomMtg.join()`.